Ingrid, a backend developer at a retail chain, knows that her shared workspace has roughly 70 service accounts, yet her request returns exactly 20. She would like them all in a single response.

The page size explains it. The Claude API's beta List Service Account Workspace Members endpoint has an optional `limit` query parameter that sets the number of results per page. Its default is 20, its minimum is 1 and its maximum is 100. Setting it to 100 covers her workspace:

```bash
curl "https://api.anthropic.com/v1/organizations/workspaces/$WORKSPACE_ID/service_accounts?limit=100" \
    -H 'anthropic-version: 2026-10-21' \
    -H "Authorization: Bearer $ANTHROPIC_API_KEY"
```

The bearer value must be an OAuth access token with the `org:admin` scope, not an Admin API key. For a workspace with more than 100 members, she passes the response's `next_page` cursor as the `page` parameter to get further results.